"Open the vents if it's above 30 degrees," a grower types into a greenhouse control assistant, and nothing happens. The developer's loop sends one request to the Claude API, prints whatever text comes back and exits, even though Claude was given functions for reading sensors and moving vents.

Two values of the response's `stop_reason` field mean that the work is unfinished. With `"tool_use"`, Claude wants to call a tool, and the application is expected to execute that tool and continue the conversation. With `"pause_turn"`, which appears in agentic flows, the model has paused and can be resumed. The loop in the TypeScript SDK needs a branch for each:

```typescript
if (response.stop_reason === "tool_use") {
  // execute the requested tool, then continue
} else if (response.stop_reason === "pause_turn") {
  // resume the paused turn
}
```

A naturally finished answer is reported separately, as `"end_turn"`.